**Managing installed skills with `legal-builder-hub`**

The `legal-builder-hub` plugin in Anthropic's Claude for Legal manages community skills after they are installed. `/legal-builder-hub:auto-updater` checks for updates to installed community skills. Two further commands are backed by the skill-manager skill: `/legal-builder-hub:disable` disables a community skill without removing files, and `/legal-builder-hub:uninstall` uninstalls a community skill that was installed via the hub. The plugin also has a scheduled agent, registry-sync, which periodically checks watched registries for updates.